An Asana Client Secret ends up in the OS keychain after the user pastes it at a hidden prompt, so it is not typed into the command line as an argument. According to the Asana plugin's `/asana-setup` instructions for Claude Code, the prompt appears when the command adding Asana's V2 MCP server includes `--client-secret` with nothing after it as a value:

```bash
claude mcp add --transport http \
  --client-id YOUR_CLIENT_ID --client-secret \
  --callback-port 8080 \
  asana https://mcp.asana.com/v2/mcp
```